A technical writer wants to show three short steps in order inside a plan page, and is searching the block list for a sequence or timeline element. The blocks reference of the html-plan plugin (anthropics/claude-plugins-community), which makes a plan as a single HTML page, points to ordinary markup for this job: for a few steps in order, use plain cards.

```html
<div class="cols"><div class="card"><h4>1 · Reader</h4><p>…</p></div>…</div>
```

An outer `<div class="cols">` holds the cards. Each step is a `<div class="card">` containing an `<h4>` heading and a `<p>` of text. In the example the heading carries the step's number and name, as in "1 · Reader", so the writer would add further cards for the second and third steps.